Clerq's patent corpus, the collection of patents behind the Clerq MCP plugin, is described by size and reach in the plugin's Claude marketplace listing. The listing puts the size at over 169M patents. For reach, it states that these patents span over 60 patent jurisdictions. Both numbers are the listing's own figures and are given as lower bounds.